**The Claude Code status line input object**

A status line command, the script that Claude Code runs to draw the custom bar at the bottom of its interface, gets its session data on stdin as a single JSON object. The top-level keys include `cwd`, `session_id`, `session_name`, `prompt_id`, `transcript_path`, `model`, `workspace`, `version`, `output_style`, `cost`, `context_window`, `exceeds_200k_tokens`, `prompt_cache`, `fast_mode`, `effort`, `thinking`, `rate_limits`, `vim`, `agent`, `pr` and `worktree`. Several of them can be absent, so a script can't assume that every key is there.

```bash
jq -r '.version'
```